Ravi has two things on his list: a login test that fails at random, and a dependency report his team wants posted weekly. He wonders whether to set up a long-running coordinating conversation with Claude for them.

That setup is Claude Code Projects, in public beta on Pro, Max, Ultra, Team, and Enterprise plans. It's meant for goals that outlast one session and keep producing tasks, and neither item qualifies.

"Fix the flaky login test" is one task that fits in a session, so Ravi should start a cloud session himself. "Post a dependency report every Monday" is one task that repeats on a schedule with no conversation around it, so he should create a cloud scheduled task on its own. A project would also use his plan faster than a single session does.